Someone at a hotel-linen rental company asked a new hire to request a beta for the internal delivery-exception assistant, which runs on Claude Platform on AWS. In the sign-up portal he finds no way to submit a request, only an option to look at something, and he suspects his login lacks rights.

The label has another meaning. When the **Enterprise Frontier Safeguards** card in the Verification Portal (https://portal.anthropic.com) shows **View**, the company has already applied for Enterprise Frontier Safeguards (EFS), which is in beta. He should check the application's page. If it shows **Finish setup**, clicking that leads to the terms. If it doesn't, the company waits for the decision.

When the portal won't open, or when neither **Apply** nor **View** explains the missing access, the place to ask is the Anthropic account team or support at https://support.claude.com/en/articles/9015913-how-to-get-support.